**What top-level `cache_control` does, and what it costs, on a thread**

Top-level `cache_control` lands on the last cacheable block of each request's `messages`. Sent on every request of a message thread (Claude API beta), it makes each turn read the earlier conversation from the cache and write the new turn. It takes one of the 4 breakpoints allowed with `thread`, and as a fixed field its value must never change within the thread. In Python, where `first` is the create response:

```python
second = client.beta.messages.create(
    model="claude-opus-5-6",
    max_tokens=1024,
    cache_control={"type": "ephemeral"},
    messages=[{"role": "user", "content": "Can I change the address?"}],
    thread={"type": "continue", "previous_message_id": first.id},
    betas=["message-threads-2026-08-12"],
)
```